Rafael is writing a runbook and wants a copy-paste terminal command that teammates can adapt to edit the organization's event receiver, without installing any library.

A curl call to the Claude API's Update Organization Webhook Endpoint operation works for that:

```bash
curl https://api.anthropic.com/v1/organizations/webhooks/$WEBHOOK_ENDPOINT_ID \
    -H 'Content-Type: application/json' \
    -H 'anthropic-version: 2026-10-21' \
    -H 'anthropic-beta: webhooks-2026-10-07' \
    -H "Authorization: Bearer $ANTHROPIC_API_KEY" \
    -d '{}'
```

Teammates set the two environment variables and put the fields to change inside the braces, for example `{"name": "Ops alerts"}`. Only fields that are sent get changed. The runbook should tell readers to keep the `anthropic-beta` line, because organization webhook endpoints are in beta and return `404` without it, or if Anthropic has not yet turned them on for the organization.